A client whose only exit from the "streaming" state is the buffered `agent.message` can hang forever in Claude Managed Agents. Turns that fail with an error or get interrupted might not deliver that message, which leaves text gathered through event deltas (beta) unreconciled. The fix is a second exit, tied to an event that arrives even in those cases and means that the preview will receive no further deltas. That event is `span.model_request_end`.